**Q: Zoom seems to have several ways to get a token and I'm a bit lost. How do I know which one fits what I'm building?**

The OAuth runbook in the partner-built Zoom plugin for Claude (anthropics/knowledge-work-plugins on GitHub) matches each Zoom OAuth flow to a use case:

- S2S (`account_credentials`) is for backend automation on your own account.
- User OAuth (`authorization_code`) is for acting on behalf of users.
- Device flow is for browserless devices.
- Client credentials is for chatbot-only scenarios.

Confirming the flow is the first check in the runbook. Its warning is that a wrong flow choice causes scope and token errors later, so the mistake can surface well after setup and look like a different problem.